An IT coordinator at a furniture maker has inherited Claude administration from a colleague who moved teams. The handover spreadsheet listing who gets which connected app looks months out of date, and she wants to see what is actually in effect.

For connectors set up with Enterprise-managed auth, the central authorization model on Claude's Team and Enterprise plans, Claude displays the current state directly. She goes to Organization settings > Connectors, selects a connector and opens its Configuration tab. Once Managed authorization is set up, Applied roles lists which roles connect through managed authorization, and Scopes shows which permissions are granted. If a team is missing, she clicks "Edit" next to Applied roles and adds its custom role or the built-in group "User, Admin, Owner, Primary owner."